**`updated_at.gte` needs a safety margin**

`updated_at.gte` on `GET /v1/compliance/apps/sessions/local` (Compliance API, Claude Enterprise) returns sessions whose last inference call is at or after the given time. Set it a few minutes before the previous run's start, never to that run's exact time. New calls become queryable only after a short processing delay, so an exact bound silently and permanently drops a session whose final call was still indexing. If the previous run started at 06:00 UTC:

```bash
curl --fail-with-body -sS -G \
  "https://api.anthropic.com/v1/compliance/apps/sessions/local" \
  -H "x-api-key: $ANTHROPIC_COMPLIANCE_ACCESS_KEY" \
  -H "anthropic-version: 2026-10-21" \
  --data-urlencode "updated_at.gte=2026-07-09T05:55:00Z"
```